Any action that will later show up as a board approval exhibit in a financing or M&A data room is treated as a major one-off. So are dissolution, winding down, bankruptcy filings and material real estate deals, as well as agreements that the charter or stockholder agreements require the board to approve. Acquisitions, mergers, asset purchases, investments, new financing rounds or debt facilities, equity issued to a new investor, and change-of-control provisions or triggers belong there too. The written-consent skill in Anthropic's claude-for-legal repository labels this group "Review flag — major one-off, outside counsel prudent".